A global installation of the Intelephense language server is done through npm with this command:

```
npm install -g intelephense
```

For anyone who wants Intelephense-based PHP features such as code completion and go to definition in Claude Code, this step is mandatory, because it is a requirement of the PHP LSP plugin from the Claude marketplace.